# The Concept-Map Template: A Playground Where the Picture Is the Control

In the Playground plugin of Anthropic's GitHub repository anthropics/claude-plugins-official, a playground is a self-contained HTML file in which a user configures something visually and then copies a generated prompt back into Claude. The plugin's playground skill includes templates for several common types. The concept-map template covers playgrounds about learning, exploration or mapping relationships. It names four uses: concept maps, knowledge gap identification, scope mapping, and task decomposition with dependencies.

The layout has three areas. A canvas runs across the top and holds draggable nodes and the edges between them, with a tooltip that appears on hover. Beneath the canvas sits a sidebar containing knowledge levels, connection types, a node list and actions. Next to the sidebar is the prompt output panel, which has a Copy button.

According to the template, this arrangement sets canvas-based playgrounds apart from the two-panel split. The interactive visual is itself the control, so users drag nodes and draw connections rather than adjusting sliders. The sidebar supplements the canvas with toggles and list controls.

Dragging carries meaning in this design. Users place nodes on the canvas so that the spatial layout reflects their mental model of the subject. A toggle or checkbox for each node decides which concepts are included, letting the user hide or show them. Three action buttons complete the set: auto-layout, which is force-directed, clear edges, and reset.